**Comparing four connector categories of the Engineering plugin: three servers, one, or none**

Anthropic's Engineering plugin, kept in the anthropics/knowledge-work-plugins repository on GitHub, groups the tools that it can connect to into categories. For each category it lists included servers, meaning MCP servers that come with the plugin, and other options that a user can connect. The number of included servers differs from one category to the next.

Project tracker, written `~~project tracker` in the plugin's files, has the most. Three servers are included: Linear, Asana and Atlassian (Jira/Confluence). Shortcut and ClickUp are the other options named for tracking work.

Knowledge base, written `~~knowledge base`, has a single included server, Notion. Its list of alternatives runs to three products, which are Confluence, Guru and Coda.

Chat, written `~~chat`, also has one included server, Slack. Only one alternative is named for it, Microsoft Teams, which makes this the shorter list of the two single-server categories compared here.

CI/CD, written `~~CI/CD`, sits at the other end from the project tracker. It is the only connector category in the Engineering plugin with no included MCP server at all. Four products are listed as options that the user can connect: CircleCI, GitHub Actions, Jenkins and BuildKite.

A team that uses Asana, Notion and Slack finds an included server for each of those three tools. If the same team runs its builds on Jenkins, that tool is a listed option, and the team connects the server for it itself.